**Design note: how far each change reaches in Claude Data**

Claude Data (Pro, Max, Ultra, Team, and Enterprise plans) offers several ways to alter a dashboard or the queries behind it. They differ in who can make them and in what they affect.

**Ordinary edits.** A person can ask Claude in the chat ("Add a filter for region," "Change this to a weekly view") or skip the request and click a title, caption, or chart to change it directly. Version history, which lists a dashboard's earlier versions, includes direct edits too. People with view-only access can't edit.

**Previewing a version.** Selecting a version in the history opens a read-only preview, and the dashboard stays as it was.

**Restoring a version.** Clicking "Restore" has a wider effect: everyone who opens the dashboard gets the restored version. The restore is logged as its own entry in version history. View-only users can't restore.

**Changing a certified query (beta).** A certified query is an official query approved by the data team, marked by a badge on the charts built on it. The result of an edit depends on permission. Someone permitted to certify updates the certified query by publishing changes. Someone without that permission can save changes, but that version goes without the badge.

**Removing a certification (beta).** Turning off "Certify query" and clicking "Save" reaches past the dashboard at hand, because dashboards that use the query lose their certified badge.